The `termination-review` skill in Anthropic's employment-legal plugin (claude-for-legal repository) tells a non-lawyer how to find an attorney, solicitor, barrister or other authorised legal professional: contact the professional regulator for a referral service. It names the state bar in the US, the SRA or Bar Standards Board in England & Wales, and the Law Society in Scotland, Northern Ireland, Ireland, Canada or Australia. Users elsewhere are pointed to their own jurisdiction's equivalent body.